**One helper for strings, block lists and full responses**

A tool-use application on the Claude API adds several kinds of content to its history: user text, lists of tool result blocks, and whole responses from Claude. A single conditional expression in Python covers all three by unwrapping `.content` when the input is a full message object and using the input as it is otherwise.

```python
from anthropic.types import Message

def add_assistant_message(messages, message):
    assistant_message = {
        "role": "assistant",
        "content": message.content if isinstance(message, Message) else message
    }
    messages.append(assistant_message)
```

The `add_user_message` helper uses the same expression with `"role": "user"`. The check relies on the `Message` class from the Anthropic Python SDK's `anthropic.types` module.